Every setup step at a bike-sharing startup gets recorded as a shell command in a runbook. Its support assistant runs on Claude Platform on AWS, and the next runbook entry must create a company-held encryption key for the assistant's workspace.

This is the key-creation step of customer-managed encryption keys (CMEK), and the AWS CLI handles it in one call. The developer saves the key policy as `key-policy.json`, works in the AWS account that hosts the Claude organization, and replaces `<REGION>` with the key's region, which matches the workspace's region:

```bash
aws kms create-key \
  --region <REGION> \
  --description "Anthropic CMEK" \
  --key-usage ENCRYPT_DECRYPT \
  --policy file://key-policy.json
```

The runbook's next line says to copy `KeyMetadata.Arn` from the output. That value is the key's ARN, and the person who adds the key in Claude needs it.